**Code review: a Python grader prompt for a Claude-graded eval**

*Submitted code.* The author wants Claude to grade an assistant's answers against rubrics, which are written descriptions of a correct answer, and then to report a percentage.

```python
def build_grader_prompt(answer, rubric):
    return f"How good is this? {answer} {rubric}"
```

*Review, measured against the pattern in the Claude Cookbook recipe "Building evals" (March 3, 2024).*

1. **Explain and separate the inputs.** The recipe's `build_grader_prompt(answer, rubric)` opens by telling Claude that it will be given an assistant's answer and a rubric. It then marks each one off as `<answer>{answer}</answer>` and `<rubric>{rubric}</rubric>`. The submission runs the two together.
2. **Return messages.** The function should return `[{"role": "user", "content": user_content}]`, not a bare string.
3. **State the standard.** "How good is this?" sets no bar. The recipe's bar is all or nothing: full compliance with the rubric criteria means correct, and anything less means incorrect.
4. **Ask for a countable label.** The score is the share of 'correct' labels in the list `grades`, computed as `grades.count('correct') / len(grades) * 100`. The list comes from calling the grading function, `grade_completion(output, question["golden_answer"])`, on every output and question pair. A free-form opinion cannot be counted that way.

*Suggested revision.*

```python
def build_grader_prompt(answer, rubric):
    user_content = f"""You will be provided an answer that an assistant gave to a question, and a rubric that instructs you on what makes the answer correct or incorrect.
<answer>{answer}</answer>
<rubric>{rubric}</rubric>
An answer is correct if it entirely meets the rubric criteria, and is otherwise incorrect.
First, think through whether the answer is correct or incorrect based on the rubric inside <thinking></thinking> tags. Then, output either 'correct' if the answer is correct or 'incorrect' if the answer is incorrect inside <correctness></correctness> tags."""
    messages = [{"role": "user", "content": user_content}]
    return messages
```